**Regular updates and context-aware embeddings for Text to SQL RAG**

Regular updates and context-aware embeddings are two suggestions in the Claude Cookbook guide "Text to SQL with Claude" (September 23, 2024) for RAG (Retrieval Augmented Generation), where a vector database of schema entries is searched for the parts relevant to a question. Regular updates means setting up a system that refreshes the vector database when schemas change, so it stays current with the real database. Context-aware embeddings include table relationships and usage patterns along with table names, with the aim of improving search relevance.